The mcp-tunnels plugin from Anthropic builds a container stack that links Claude to an MCP server in a private network. Once that stack is running, Claude can reach the routed server at an address of this form:

```
https://<subdomain>.<your-tunnel-domain>/<path>
```

Nothing listens on a public port while the server is reachable this way.